# A conversation about token usage when leaving Claude Haiku 4.5

Two engineers discussed a multi-turn research assistant on the Claude API. It ran on Claude Haiku 4.5 with extended thinking, the mode that sets a fixed `budget_tokens` allowance, and was headed for Claude Sonnet 4.6.

The newer engineer asked whether they could try adaptive thinking on the current model first and change models afterwards. Her colleague said that order was not available. Claude Haiku 4.5 has extended thinking only, as does the deprecated Claude Opus 4.5, so `budget_tokens` remains in those requests until they go to a model that supports `"adaptive"`. For this project the model change had to come no later than the thinking change.

She then asked what could shift in the usage numbers. He pointed to the handling of old thinking blocks. Claude Haiku 4.5 strips the thinking from earlier turns, whereas Claude 4.6 and later models, including Claude Sonnet 4.6, keep those blocks in the context and bill them as input. A long conversation therefore carries input on the new model that the old one discarded.

He added a one-time effect involving the prompt cache. The cached prompt includes the thinking settings, so the first request after a switch from extended to adaptive thinking is a cache miss.

She wanted to know how they would judge the result. They agreed to replay a sample of real requests before redirecting any traffic, and to set three things beside the earlier results: the quality of the answers, the latency, and the count in `usage.output_tokens_details.thinking_tokens`.